A coding agent for a mobile studio summarized its session early on using a model without preserved thinking. The session has since continued on claude-opus-5-6, and the developer fears that early summary has spoiled all reasoning from now on. He considers restarting the session.

Under Claude API compaction (beta, header `compact-2026-09-04`), a restart isn't needed for that reason. A compaction counts against a thinking block only if it ran after the block was produced. Thinking that Claude produces once a compaction block is in place is bound to that block, and it stays valid through later compactions that meet the conditions.

From here on, he runs every compaction on a model with preserved thinking, sends the turns kept after the block unchanged and directly after the summarized messages, and leaves `system` and `tools` the same. The newer thinking then survives.